**The subject check at a Claude Tag gateway**

The subject check decides which agents a gateway admits under Claude Tag's federated agent access. It should accept the full subjects of your listed agents plus the **Control subject**, a reserved agent used by the connection check. At minimum, it accepts every subject beginning with your **Subject prefix**, including the `/agent/` part:

```
wimse://identity.anthropic.com/org/<your organization ID>/agent/
```

Leaving the **Control subject** off a list fails the connection check. Leaving an agent off rejects that agent's requests.